# Design note: a staff-only room booking MCP server with OAuth

**Goal.** Staff book meeting rooms by asking Claude in the Claude app, and each booking is made in the requester's name. The MCP server uses OAuth, the standard that lets each person sign in with their own account.

**Identity provider.** The identity provider is the service that manages staff accounts. Before any building starts, we compare ours against the requirements in Claude's authentication guide. The preferred outcome is support for Client ID Metadata Documents (CIMD), the recommended way to recognize apps like Claude. Dynamic Client Registration, an older approach, still works with Claude, but the MCP specification has deprecated it.

**Permissions.** A successful sign-in doesn't decide what a person may see or change. Our server code makes that decision. Many identity providers let anyone sign up, so the server also confirms that each person belongs to a staff group. Every tool requires sign-in, because even the list of available rooms is for staff only.

**Calls to the booking system.** The access token that Claude sends, a temporary secret identifying one person, is meant for our MCP server alone. The MCP specification forbids forwarding it to another API. The server holds its own API key for the company's booking system and uses that separate secret for those calls.

**Rollout.**
1. The company enters the server's URL in the Claude app's organization settings, under Connectors.
2. Each staff member finds the server in their own list of connectors and clicks Connect.
3. The company's usual sign-in page opens, and once the person signs in, Claude can book rooms in their name.